**Building an inventory of what was uploaded**

Noor, a Claude Enterprise administrator, unzips every package by hand to list what is inside. The response from Create Plugin in the Claude Plugins API (`POST /v1/organizations/plugins`) can supply that list.

The returned Plugin object has `type` `plugin`, an `id`, and a `components` array describing what the served version contains. The array is null when the contents are not enumerated. Each component's `type` is `agent`, `cli`, `command`, `hook`, `mcp_server` or `skill`.

The meaning of `name` depends on the kind. It is the skill's, command's or agent's name, an MCP server's key in the manifest, the event a hook runs on, or a CLI's executable. The `description` is always null for MCP servers, hooks and CLIs, so Noor's report leaves those cells blank.

The API excludes Claude Console organizations and organizations with HIPAA readiness enabled.